**Why collecting tool calls before replying can stall a session**

A Claude Managed Agents client that gathers several tool calls before answering any of them may be waiting for a call that the server is withholding until earlier ones get replies. The fix is to respond to each call without waiting for further ones. Nothing requires the session to leave `running` first, and no sequence is imposed on the replies. This is how answering works in sessions created with `async_tools={"type": "enabled"}`.